Intuit Credit Karma is a plugin listed in the Claude marketplace, at claude.com/marketplace/plugins/intuit-credit-karma, and the listing offers an "Add to Claude" link for adding it. The listing summarizes the plugin in the phrase "Credit score factors & insights" and states its purpose in one sentence: "Credit Karma helps you understand your credit health."